**I'm trimming tools from my request to keep it lean. Can the code execution tool go if all I want is the `pdf` Skill?**

Keep it. The code execution tool is a prerequisite for every Agent Skill on the Claude API, the pre-built `pdf` Skill included, because that tool's container is where Skills run.

The dependency comes from how Skills work. A Skill is a directory on a filesystem, and Claude opens its `SKILL.md` instructions, reads referenced files and runs bundled scripts with bash commands. On the API, the code execution tool provides that environment. A working Messages API request therefore has both parts: the Skill's `type` and `skill_id` in `container.skills`, and the code execution tool. The rule is the same for custom Skills uploaded through `/v1/skills`.